**Choosing the marketplaces that users can add in Claude Desktop on 3P**

Blocking all user-added marketplaces isn't the only option in Claude Desktop on third-party (3P). Starting with version 20.24353.0, an administrator can decide which marketplaces users are able to add by editing the JSON in the Enterprise Admin Console. Any list already saved there applies as well, which makes a review necessary ahead of device updates. The keys to set are `strictKnownMarketplaces` or `blockedMarketplaces`.